`files/_data.jsonl`, the content file in a Compliance API ZIP download of a Claude Data dashboard (`claude_dashboards`) or a Claude Motion film (`claude_motion`), holds records that can identify people. For a dashboard, the file also includes saved query results, and these contain rows that were fetched with one member's access to a data source. The file arrives in the archive produced by the Download Code Artifact Content endpoint.